**Inherited 900 eval cases for a Claude-powered app. Must the owner read all 900 before approving?**

No, and they realistically wouldn't, since reviewers stop reading every case once a set is well past a hundred inputs. For a large set, give the owner a stratified sample, which means cases drawn from each group in the set instead of just the first few dozen. They read those actual cases and say whether the inputs represent what the app sees. For the remaining cases, rely on programmatic checks. The approval itself is still required: the sample changes how much the owner reads, and you still wait for their yes before proceeding.